# Self-test: true or false about summaries and skipped models on Claude message threads

The statements concern message threads, a beta Messages API feature (header `message-threads-2026-08-12`) in which the server keeps the conversation between requests.

**1. A continue request can overwrite the first fifty turns with a short recap.**
False. Threads only accept additions. Compacting requires a new thread that begins from the summary.

**2. A summary written by your own code needs a second beta header.**
False. It goes out as an ordinary message in a new create request with `system` and `tools`. No extra header is involved, and every model and platform that supports threads allows it.

**3. The API can summarize a threaded conversation once it reaches a token threshold.**
True on the Claude API, Claude Platform on AWS, and Claude in Microsoft Foundry, where a thread takes one form of the `compact_20260112` edit.

**4. Compaction on demand is another option on a thread.**
False. Threads don't support it.

**5. Every response with `stop_reason: "refusal"` calls for a new thread without the refused turn.**
False. That is the normal recovery, but a response holding a `compaction` block is different: what was refused is the summary, the API saved nothing, and the normal recovery doesn't apply.

**6. With server-side fallback on the Claude API, a listed fallback model that can't be used on a thread triggers an error.**
False. If the conversation can't be rebuilt for that model, the API skips it and reports no error. Claude Sonnet 5.5 might be skipped on a Claude Sonnet 5.6 thread, and Claude Opus 5.5 on a Claude Opus 5.6 thread. A refusal from the requested model reaches you when no fallback remains. Sending the full conversation without a thread is how to fall back to the skipped model.